**Organization-restricted Compliance API keys: what was added on December 8, 2026**

An organization-restricted Compliance API key is one limited to a single organization rather than to its parent organization. On December 8, 2026, such keys began returning more of the Activity Feed: sign-ins, sign-outs, and changes to the parent organization's security settings. The rollout reached parent organizations gradually. Keys issued for the parent organization were unaffected and continued to return the activities they returned before.